**Drafting a proposal or letter of inquiry from existing documents**

Three kinds of material give Claude what it needs to draft a grant proposal or a letter of inquiry: the application guidelines from the funder, one or two proposals the nonprofit wrote earlier, and its most recent outcomes report. Because errors by Claude are possible, the user compares each number in the draft with the citation Claude gives for it. In Claude Cowork, the Claude for Nonprofits skill for this job is `/grant-proposal-writing`.